`session.status_idle` remains the event that ends a drain loop, the client loop that reads a Claude Managed Agents (beta) session's events, even when the session runs an outcome (a rubric-graded task). The condition, in JavaScript or TypeScript, also excludes sessions that are waiting on the client:

```javascript
if (event.type === 'session.status_idle' && event.stop_reason?.type !== 'requires_action') break;
```

`span.outcome_evaluation_end` must not serve as the only gate, since a `needs_revision` result leaves the session running.